`RepResult.status` flags a repetition (rep) that did not finish as `'ok'` in hillclimb state schema v2, the claude-api skill's eval report format. The field is present only in that situation, with `'truncated'` as one example value, so an ok rep has no `status` key. Whenever it is present, the rep's `scores` map is the empty object:

```json
{ "rep": 2, "status": "truncated", "scores": {} }
```